`CLAUDE_CODE_API_KEY_HELPER_TTL_MS` sets the cache lifetime for the output of `apiKeyHelper`, the Claude Code setting that runs your own command to produce the credential for model requests. Claude Code caches the value that the command returns and reruns the command after the lifetime has passed. If you don't set the variable, the lifetime is five minutes.